`ANTHROPIC_API_KEY` takes precedence over `ANTHROPIC_AUTH_TOKEN` in the Anthropic SDK and the `ant` CLI. When both environment variables are set, requests authenticate with the API key. A shell meant to use a bearer token, such as an `org:admin` OAuth token for the Admin API, should therefore have the API key variable unset:

```bash
unset ANTHROPIC_API_KEY
```